Marek runs a research dashboard where analysts can send follow-up notes while the agent is busy. Sometimes Claude Code began a turn on its own, such as a resume, and took in those notes partway through. His dashboard showed them as unanswered because nothing tied them to that turn. The Claude Agent SDK for TypeScript addressed this in version 0.3.265. It added `user_message_uuid` and `user_message_uuids` to the first reply and the result of a turn that Claude Code started itself, naming the messages sent by the application that the turn picked up mid-turn. After upgrading to 0.3.265 or later, Marek checks both fields on the first reply and the result of these self-started turns and marks each named note as handled by that turn.